**The Compliance API is locked on for our linked Console org thanks to EFS, so listing groups and projects should just be a matter of the right scopes, correct?**

Scopes alone won't get you there. For a linked Claude Console organization with Enterprise Frontier Safeguards (EFS), Compliance API endpoints such as those for users, groups, roles, chats, files and projects stay unavailable while the parent organization's Compliance API is off.

The error depends on the key:

- A key that holds the right scopes gets a 400, "Compliance API not enabled".
- A Console Admin API key (`sk-ant-admin01-...`) gets a 403, because that key type can't carry those endpoints' scopes.

In this state only a short list of endpoints works, including the Activity Feed at `GET /v1/compliance/activities`, and only with a credential restricted to your organization.